Chloe's travel assistant handles plain chat without trouble. It fails with HTTP 400 whenever it passes a picture by web link, lets Claude open a page, or connects an outside tool server. She has been debugging these as three separate faults.

They share one cause. The Claude API's Messages API (`POST /v1/messages`) returns `organization_url_fetch_disabled` in `error.details.error_code` when Anthropic has turned off three things for the organization: URL image and document sources, the `web_fetch` tool, and `mcp_servers`. A request from that organization cannot use them.

A similar code describes a different situation. `organization_media_urls_disabled` (HTTP 403) means that an admin of the organization turned off URL sources in the Console. With the 400 code that Chloe sees, the switch was Anthropic's.